**Q: Scholar Gateway searches every major publisher, right? Otherwise it's just Claude answering from memory.**

Neither is the case. Scholar Gateway (Beta), Wiley's connector for Claude, provides access to Wiley content only. Additional publisher sources have been announced as coming later, so don't treat its results as a search across all publishers.

Within that scope, the answers don't rest on general AI knowledge. Scholar Gateway searches current literature from Wiley journals and research databases and delivers evidence-backed answers with complete source metadata. The collection it searches holds more than 3 million journal articles across key STEM subjects, and responses include citations and DOI links that you can verify yourself.